**Q: I'd like a "show reasoning" panel in my app. Which setting gets Claude Haiku 5.5 to return something I can display there?**

Set `thinking.display` to `"summarized"`. That is the `display` field inside the request's `thinking` setting, and it makes Claude Haiku 5.5 return summarized thinking.

You have to ask for it explicitly. Claude Haiku 5.5 omits thinking text by default, a change from Claude Haiku 4.5, even though adaptive thinking (the model deciding when and how much to think) is on by default. Without the setting, your panel has no thinking text to show. What you receive with `"summarized"` is a summary, so label the panel accordingly. Pick the thinking blocks out of the response by their `type` field.